`managedMcpServers` is a Claude Code setting that provides remote MCP (Model Context Protocol) servers to every user. These servers come alongside the MCP servers that users add themselves. The key works only in managed settings, the configuration an organization deploys, so it is out of scope in `~/.claude/settings.json`, `.claude/settings.json`, and `.claude/settings.local.json`.